To keep people with email addresses on a company's verified domains from opening new Claude organizations or personal accounts, a parent owner or admin uses centralized management (Enterprise plans, beta) at admin.claude.com. The side menu's Security page shows the HIPAA status of each organization, while the control for this block is elsewhere: on the Organizations page, under its Security heading, named Restrict organization creation.